**Q: I'm new to TDengine IDMP and I'd love to just describe a panel in words and have it built. Is there anything in the IDMP Plugin for Claude that works from a prompt?**

Yes, the skill to look at is idmp-ai, the IDMP AI skill in the TDengine IDMP Plugin on the Claude plugin marketplace. One of its listed uses is creating analyses or panels from prompts. It can also generate recommended questions or recommended panels. Beyond generating things, idmp-ai is used to confirm that AI is available and that there is usable data, and to inspect chat sessions.